**Generating a very long manual in one response**

A technical publisher produces equipment manuals that run to about 250,000 tokens. Its script stitches several responses together because the synchronous Messages API stops at 128K output tokens on the model it uses, Claude Mythos 5.

A beta option on the Message Batches API raises the ceiling for certain models. Sending this beta header allows up to 300k output tokens:

```
output-300k-2026-03-24
```

The supported models are Claude Opus 5.5, Claude Opus 5, Claude Sonnet 5.5, Claude Sonnet 5, Claude Haiku 5.5, Claude Opus 4.8, Claude Opus 4.7, Claude Opus 4.6, and Claude Sonnet 4.6. Claude Mythos 5 is not on that list.

To get a manual in a single response, the publisher picks a listed model, submits the job through the Message Batches API, and includes the header. Batch requests are also 50% off.